**If the result's `subtype` is `"success"`, I can trust that `structured_output` is populated, can't I?**

You can't. An Agent SDK result message may end with `subtype: "success"` while `structured_output`, the field holding output validated against your schema, is empty. In Python it's `None`, and in TypeScript it's `undefined`. The run did complete, but it produced no validated output.

Application code should handle that combination as a failure, so test the field itself in addition to the subtype:

```python
if message.subtype == "success" and message.structured_output is None:
    raise RuntimeError("Run finished without validated output")
```

Two causes to investigate afterward are a request that Claude declined and a schema that no output can satisfy.